**Do I have to strip backticks and markdown from Claude's moderation reply before I parse it in Python?**

Anthropic's example handles formatting in the prompt instead. Its function `moderate_message_with_definitions`, which checks a message against defined unsafe categories using `claude-haiku-4-5-20251001`, hands the reply text straight to `json.loads`. To make that possible, the prompt demands a JSON object alone and explicitly rules out markdown formatting and code fences:

```
Respond with ONLY a JSON object, using the format below:
{{
  "violation": <Boolean field denoting whether the message should be moderated>,
  "categories": [Comma-separated list of violated categories],
  "explanation": [Optional. Only include if there is a violation.]
}}
Do not include markdown formatting or code fences in your response.
```

The braces are doubled because the prompt is a Python f-string. `violation` and `categories` are joined by `explanation` only when a violation exists.